To find out whether a `CLAUDE.md` file, a rule or a skill description made it into a Claude Code session in the first place, you need a view of what fills the context window. That view has seven categories, namely conversation messages, skills, memory files, custom subagents (each labeled with where it loaded from), MCP tools, system tools and the system prompt. Typing `/context` in the session produces it, and it is the check to make before any of the more specific commands.